**Chess Analysis: a Claude plugin for reviewing finished games**

Chess Analysis is a plugin listed in the Claude marketplace. Its job is to review chess games that have already been played. The user pastes a finished game into the conversation, and Claude has Stockfish, a chess engine, check every move so that the user can see where the game turned.

The marketplace listing describes what comes back from that check. Claude explains the blunders in the game and points out the stronger moves. It also gives the user a page to print, and that page carries boards and a chart.

Two items make up the plugin, according to the list of what it includes. The first is Pagespool for Stockfish, which connects to api.pagespool.com. The second is named chess-analysis, and its description sets out the kinds of requests it is meant to handle, such as a request to have a finished game reviewed or analyzed.

Put together, the arrangement divides the work in a recognizable way. Stockfish checks each move of the game, and Claude writes the explanation of what went wrong and what would have been better, then delivers it on a printable page.